**Batch job here, kicking off lots of Claude Managed Agents sessions. Can I cut the requests per session from two to one?**

Yes, with the optional `initial_events` array, which merges creation and the first send. Events are processed in list order. In Python:

```python
session = client.beta.sessions.create(
    agent=AGENT_ID,
    environment_id=ENVIRONMENT_ID,
    initial_events=[
        {"type": "user.message", "content": [{"type": "text", "text": "Summarize the changelog."}]},
    ],
)
```

Only `user.message` and `user.define_outcome` are accepted, up to 50 events, and one invalid event rejects the whole request with no session created. A non-empty list creates the session directly in `running`, so check `status` on the create response instead of waiting for an `idle` to `running` transition. The response does not echo the events; `sessions.events.list(session.id)` reads them back.